**Q: I run several Claude Code sessions that talk to each other. Can one session pass along my approval so that another one goes ahead with a restricted action?**

No. Claude Code 2.1.166, released on June 6, 2026, hardened cross-session messaging so that messages relayed from other Claude sessions through the `SendMessage` tool no longer carry user authority. A receiving session doesn't treat such a message as if it came from you. It refuses relayed permission requests, and auto mode blocks them as well. If you built a setup in which one session hands out approvals to the others over `SendMessage`, it stopped working that way with 2.1.166.